**Getting the error message when a tool fails (Python Agent SDK)**

When a tool execution fails, the Python Agent SDK calls hook callbacks for the `PostToolUseFailure` event. The message from the failed execution is the string under `error`. Alongside it are the name of the tool that failed (`tool_name`), the input parameters it used (`tool_input`) and the unique identifier of the tool use (`tool_use_id`). These fields belong to `PostToolUseFailureHookInput`. A tool cancelled through `interrupt()` is an exception, since that cancellation does not trigger the event.

```python
def log_failure(hook_input):
    print(hook_input["tool_name"], hook_input["tool_use_id"])
    print(hook_input["tool_input"], hook_input["error"])
```